**What Claude Code 2.1.218 accepts and refuses in skill, plugin and agent files**

Six more values became valid for boolean fields in skill and plugin frontmatter with Claude Code 2.1.218: `yes`/`no`/`on`/`off`/`1`/`0`, in any letter case, with `true`/`false` still working. One rule became stricter in that version. Plugin namespacing has a reserved character, and an agent markdown file is refused if the agent's name includes it. The character is the colon, `:`.